Priya, a platform engineer, has been asked to write her team's internal notes on how their Model Context Protocol (MCP) integration should keep users signed in without repeated logins. A colleague sends her SEP-2207, "OIDC-Flavored Refresh Token Guidance." It is a Standards Track proposal, created on 2026-02-04, that has reached Final status. It gives MCP implementations guidance on issuing and requesting refresh tokens, particularly when an Authorization Server supports the `offline_access` scope.

The proposal is the right place for Priya to learn the reasoning behind the design. It is preserved as a historical record of the design as accepted, though, and protocol changes made after finalization do not appear in it. For binding requirements, her notes should cite the current MCP specification and its changelog.